**`attachVideo` and `detachVideo` on `Stream`**

`attachVideo(userId, quality)` is a video function of `Stream`, the media object that `client.getMediaStream()` returns in the Zoom Video SDK for Web, and it returns a `VideoPlayer`. Its counterpart `detachVideo(userId, element?)` returns either one `VideoPlayer` or an array of them. The Zoom plugin's "Singleton Hierarchy: Navigation Guide" lists two canvas-based functions beside them, `renderVideo` and `stopRenderVideo`, and marks both as deprecated.

```
attachVideo(userId, quality)     → VideoPlayer
detachVideo(userId, element?)    → VideoPlayer | VideoPlayer[]
renderVideo(canvas, userId, ...) → ExecutedResult [DEPRECATED]
stopRenderVideo(canvas, userId)  → ExecutedResult [DEPRECATED]
```